A user who wants to set up a governance profile turns to cold-start-interview, and one who wants to alter it later turns to customize. For an EU AI Act system inventory there is ai-inventory, for impact assessments aia-generation, for keeping client contexts apart matter-workspace, and for finding policy drift policy-monitor. All six of these skills come with AI Governance Legal, a plugin in the Claude marketplace.